A platform engineer named Tomasz asked the Claude Office add-in to send two custom headers to his firm's gateway. The application tag shows up in the logs, but his replacement `User-Agent` never arrives, and no error appeared.

He set them through `inference_headers`, the manifest key holding a JSON object of extra headers for gateway requests. The add-in treats its values as opaque, but it reserves certain names and silently drops them: `Authorization`, `x-api-key`, `Content-Type`, `Host`, `Content-Length`, `User-Agent`, `Cookie`, and any header matching `anthropic-*`, `x-amz-*` or `x-goog-*`. Those headers carry the add-in's own authentication and protocol negotiation.

Tomasz needs to move the information into a header whose name is not reserved, in the style of this one:

```bash
inference_headers='{"x-application-id":"app123"}'
```